Organization discovery, the Claude Console feature for finding and joining a company's organization during sign-up, isn't available to organizations that have single sign-on (SSO) enabled. For those organizations the feature doesn't apply, and their existing provisioning settings remain unchanged, including any just-in-time provisioning. An Admin who wants to enable organization discovery can do so only after SSO has been turned off.